A known parameter with an unusual value needs no separate "additional property" call in the Anthropic Java SDK. When a JSON body field of the Claude API is documented but the wanted value either isn't documented or isn't supported by the SDK, the field's own builder method still does the job. Three Messages values can't be handled like this: `model`, `maxTokens`, and `thinking` if it is non-null. For the rest, wrap the value in a `com.anthropic.core.JsonValue` and pass that object in:

```java
MessageCreateParams.builder()
    .model(Model.CLAUDE_OPUS_5_6)
    .maxTokens(1024L)
    .addUserMessage("Hello, Claude")
    // a string where a list is documented
    .stopSequences(JsonValue.from("STOP"))
    .build();
```